**`ClaudeSDKClient.get_server_info()`**

`get_server_info()` gives back the server's initialization info, which includes the available commands and output styles. It is an async method on `ClaudeSDKClient`, the Python Agent SDK class for conversations that span multiple exchanges, and it takes no arguments. The return type is `dict[str, Any] | None`, so the result is either a dictionary or `None`.

```python
async def get_server_info(self) -> dict[str, Any] | None
```